`UseCache: anthropic.Bool(false)` tells the web fetch tool to bypass the cache. The setting goes on `WebFetchTool20260318Param`, the Anthropic Go SDK struct for that Anthropic-defined tool, and the value is written with the `anthropic.Bool` helper. `Name` and `Type` can stay at their zero values, so this can be the only field in the literal. Wrap the struct in `ToolUnionParam` with its matching `Of*` field before adding it to `Tools:`.

```go
fetch := &anthropic.WebFetchTool20260318Param{UseCache: anthropic.Bool(false)}
```